The reviewer note in the Policy Redraft Memo, produced by the policy-redraft skill of Anthropic's claude-for-legal regulatory-legal plugin, has five items. Sources says whether the CourtListener research connector verified the cites or whether they come from training knowledge and need verifying. Read lists which policy sections were reviewed and what wasn't read. Flagged for your judgment counts the items marked `[review]` inline, or says none. Currency reports whether the rule's status is verified or unverified. Before relying lists what to confirm first.